Two engineers on a Ruby real-estate listing assistant disagree in code review. One says that adding a follow-up message makes their code responsible for the whole conversation record. The other says the SDK still handles it.

In the Claude Ruby SDK's beta tool runner, the answer depends on where the call happens. Taking over message history means that the runner does not append that turn's assistant message or tool results, and the application must keep the conversation valid. A takeover occurs when code inside an `each_message` or `each_streaming` block reassigns `runner.params[:messages]` or calls `feed_messages`.

Calling `feed_messages` between `next_message` calls does not take over, and the turn is already appended when `next_message` returns:

```ruby
message = runner.next_message
runner.feed_messages({role: "user", content: "Also show two-bedroom listings."})
runner.run_until_finished
```

Inside a block, the code must add the assistant message and tool result itself for the turn to count.